**How long `$.store` values last in a Claude Code mod**

`$.store` is the longest-lasting storage available to a Claude Code mod, a plugin that can draw in the interface. A value stays until the mod deletes it, or until no session has read or written the store for `cleanupPeriodDays`. In an Anthropic-hosted cloud session, values can be missing sooner than that. Use `$.store` for settings, history, and anything the user expects to find the next time they open Claude Code.